`googlecloud.NewClient()` in Go, `GoogleCloudBackend` in Java, and `google_cloud::Client` in Rust are what SDK code uses for Claude Models on Google Cloud (Anthropic managed). Each replaces a name used with Claude Models on Google Cloud (Google managed), so a migration edits the code that imports and creates the client:

| Language | Google managed | Anthropic managed |
|---|---|---|
| Go | `vertex.WithGoogleAuth()` | `googlecloud.NewClient()` |
| Java | `VertexBackend` | `GoogleCloudBackend` |
| Rust | `vertex::ClientBuilder` | `google_cloud::Client` |